Claude Design pairs a conversation with a canvas, the surface where Claude generates a working design. The typical flow has seven steps:

1. Start a design from a conversation or the Artifacts tab.
2. Attach or import the design system (brand colors, typography, component patterns) that Claude should build with.
3. Add context such as screenshots or a codebase.
4. Describe what to build.
5. Review the result on the canvas.
6. Refine through chat, direct canvas edits or inline comments.
7. Export or share the design.